The `compaction` request parameter, set to `{"type": "summarize"}`, asks the Claude API for an on-demand summary of a conversation. The application puts the conversation as it currently stands in `messages` and adds the parameter to the request body:

```json
"compaction": {"type": "summarize"}
```

Such a request is not one of the conversation's turns; it is a separate call made to obtain the summary. On-demand compaction is in beta, so the call also needs the `compact-2026-09-04` beta header.